Marcus manages laptops for a property agency. Agents should be able to ask Claude about their inbox, but he doesn't want Claude sending messages or uploading files from those machines.

With the remote Microsoft 365 connector in Claude Desktop on 3P, he blocks the write tools in the managed configuration. In `managedMcpServers`, he finds the `m365` entry and sets each write tool to `"blocked"` in its `toolPolicy`:

```json
"toolPolicy": {
  "outlook_send_mail": "blocked",
  "sharepoint_upload_file": "blocked"
}
```

Anthropic's Microsoft 365 connector security guide lists each write tool's name and the scope it needs, so he can cover all of them.

A block leaves the scopes approved in Microsoft Entra untouched. An agent who signs in on a device without the block can still take write actions. To limit the account itself, Marcus also uses an Entra control, such as revoking the write scopes.